The Post-hoc Analyzer agent of the skill-creator plugin, which explains the outcome of a blind comparison between two skills, receives seven parameters in its prompt:

- `winner`: "A" or "B", from the blind comparison
- `winner_skill_path`: the skill that produced the winning output
- `winner_transcript_path`: the winner's execution transcript
- `loser_skill_path`: the skill that produced the losing output
- `loser_transcript_path`: the loser's execution transcript
- `comparison_result_path`: the blind comparator's output JSON
- `output_path`: where to save the analysis results